Marta runs IT for a logistics firm on a Claude Enterprise plan. She wants only the engineering group to have a certain feature, so she switched it off for the whole company and then ticked it on in the engineers' role. The engineers still can't see it.

Her setup is backwards. With role-based permissions on Enterprise plans, any feature that is controlled per group must first be enabled at the organization level. When a feature is toggled off there, no custom role can grant it. For these settings, both the organization setting and the role setting have to be on.

An Owner should turn the feature on under Organization settings > Capabilities, since enabling features organization-wide requires the Owner role. The engineering custom role then grants it, and other custom roles leave it out. Build the roles first, so they enforce access when the feature goes on.